**Don't Claude's memory files expire by themselves after a while?**

*I assumed Anthropic cleans up old memories on its side, so I never wrote any cleanup code for the memory tool.*

That cleanup is your application's job. The memory tool operates client-side: Claude asks for operations on files under `/memories`, and your application carries them out against storage that you control. You decide where and how the data is kept, which puts retention in your hands too.

To handle expiration, periodically delete the memory files that haven't been accessed in a long time. The signal to go by is how long it has been since a file was last accessed, and the length of that period is yours to choose.